The per-request limit on images and PDF pages in the Claude API is 600. For models with a 200k-token context window, the limit is 100. Request size limits apply separately from the token limit of the context window, and a request carrying many images or large documents might reach those size limits first, while it still has tokens to spare.